Checking an email campaign's performance, reading the outcome of an A/B test, finding a contact or browsing audience segments can all be done by asking Claude in ordinary words, with no need to step out of the chat. This is the claim made in the Claude marketplace for the Brevo plugin, and it applies after the user has connected Brevo to Claude.